**`bash_code_execution_tool_result` blocks and Skill output files**

`bash_code_execution_tool_result` is the type of code-execution tool result block that holds the IDs of files created by Agent Skills (folders of instructions, scripts and resources) in a Claude Messages API response. When its `content` has type `bash_code_execution_result`, that object's own `content` list contains `bash_code_execution_output` blocks, each carrying a `file_id`. With the Anthropic Python SDK, extraction looks like this:

```python
def extract_file_ids(response):
    file_ids = []
    for item in response.content:
        if item.type == "bash_code_execution_tool_result":
            content_item = item.content
            if content_item.type == "bash_code_execution_result":
                for file in content_item.content:
                    file_ids.append(file.file_id)
    return file_ids
```